**What you lose in Outlook when a sign-in ends**

Saved Outlook conversations disappear together with their attachments, and the Writing style field loses its text. From the Outlook Instructions field, the text that Claude added is removed. Two local stores are affected as well: `claude-mail-style` loses the style guide, scratchpad, saved draft edits, and draft preferences, while `claude-office-snipped-results` retains only the time of the deletion. This permanent removal is the deletion of Claude for Outlook data that Claude for M365 performs at a sign-out or an account switch.